Claude Mythos 5.1 (`claude-mythos-5-1`) and Claude Fable 5.1 (`claude-fable-5-1`) can act as the advisor for almost every executor listed for the Claude API's advisor tool. In this beta feature, the executor performs the task and the advisor returns a plan or course correction mid-generation. All listed Opus, Sonnet and Haiku executors accept the two models, as do the version 5 and 5.1 Fable and Mythos executors. The exceptions are Claude Fable 5.2 and Claude Mythos 5.2 executors, for which a 5.1 advisor is an invalid pair.